**accrual-schedule**

`accrual-schedule` is a skill in the Month End Closer plugin in the Claude marketplace. Used during month-end close, it builds the period-end accrual schedule. For each accrual it does three things: computes the entry, cites the support and drafts the journal entry (JE). The JE that it writes is a draft for controller approval, not a posting.